System statuses in Zoom Contact Center are managed through five API operations. Two act on `/contact_center/system_statuses`: GET returns the list and POST creates a new status. The remaining three act on `/contact_center/system_statuses/{statusId}`, where GET retrieves one status, PATCH updates it and DELETE removes it. In the endpoint inventory that the Zoom plugin for Claude keeps for the Zoom Contact Center API, these five make up the tag named Agent Statuses.